**Leftover record after Office closes during a tool call**

When Office or the add-in shuts down or reloads in the middle of a tool call, that call's local record stays behind. It is cleared at the next opening of a Claude for M365 add-in sharing that store, provided the call began more than 10 minutes earlier. Normally the record goes sooner: at the end of the call, or when the user stops Claude, begins a new chat, or opens a saved one. It is also removed while Claude awaits an answer or approval, and rewritten afterwards. The store is `claude-office-inflight`.